"Controller" is the role that Anthropic's Commercial Terms of Service give to a commercial customer that creates a Claude for Work account, which means an account on the Team or Enterprise plan. The role covers the data submitted by the customer's Users. As Controller, the customer decides who can be a member of its team, instructs Anthropic on how submitted data can be used, and may access and export that data. Anthropic holds the other role, "Processor."